**Single quotes inside a Claude Approvals condition**

Single quotes have three uses within the double-quoted string of a condition in `.claude/approvals.yml`. They go around a login, around a branch pattern, and around a whole `!` item in a list of people, with the `!` inside the quotes. They don't go around a team, a `bot:` name, or a fact when it has no `!`. The first line below quotes a `!` item, and the second quotes a login but leaves the team bare.

```yaml
"ANY pr/authors = [humans, '!acme/interns']"
"ALL pr/authors = ['ana-acme', acme/payments]"
```